**What fields tell me a Claude model's limits, and do I have to fetch models one at a time to see them?**

The Models API began returning three capability fields on March 18, 2026: `max_input_tokens`, `max_tokens` and a `capabilities` object. They appeared on both of these calls:

```
GET /v1/models
GET /v1/models/{model_id}
```

The first is the list call, so a single request covered the listed models with no need to loop over IDs. The second looked up one model by its ID. With either, an application could discover a model's token limits and what it supported programmatically, for example in a startup check that read `max_tokens` for the model it was configured to use.